**Getting new models sooner for a language-tutoring app**

A startup that runs a language-tutoring app calls Claude through Amazon Bedrock. Its developers want to try new models and beta features soon after they appear, while still buying through AWS. On Bedrock, feature availability follows the Amazon Bedrock release schedule.

Claude Platform on AWS fits this goal. It is the Anthropic-operated platform reached through an AWS account, with AWS supplying authentication, IAM access control and billing. After migrating from Bedrock, the team typically gets new models and features on the same day as the first-party Claude API, subject to some feature limitations.

More Claude API beta features also become available than on Bedrock. The team turns on a beta feature by sending the `anthropic-beta` request header, which passes through Claude Platform on AWS. The feature limitations apply to betas as well, so a particular beta should be checked before the app depends on it.